Token rotation for an MCP tunnel (Claude Platform, research preview) is performed with **Rotate token** on the tunnel's detail page in the Claude Console, and it requires the admin role in your organization. One click makes the current tunnel token invalid and issues its replacement. Any cloudflared connection that is already established stays up through the change. That gives you a three-part sequence: rotate the token, redeploy your tunnel stack with the new value, and allow the old connections to drain.